Three weeks into her first job on a hotel group's marketing team, Mei has a good idea for a campaign but little experience with the Adobe software her department uses. Her manager asks whether she needs months of training before she can act on ideas like this one, or whether an assistant could shorten the path.

The Claude marketplace listing for Adobe CX Enterprise Coworker speaks to this case. It claims that Coworker helps marketers in three ways: expediting and automating workflows, accelerating decision-making, and turning ideas into action. The listing adds that this happens "without requiring deep product expertise." Users work through natural language across Adobe CX Enterprise, which is how the plugin is meant to serve a newcomer like Mei. These are the listing's own claims about the plugin, and her manager can weigh them as such.